A data engineer at a publishing house has been asked to start collecting the company's Claude activity and chats automatically. He has written the outline of a job, but nothing is switched on, and he doesn't know whom to ask. His manager and the help desk both say they can't find a switch.

The feature he needs is the Claude Compliance API, which pulls activity feed events, chat data, and file content programmatically. In a Claude Enterprise organization, enabling it is reserved for one person: the organization's Primary Owner. That person opens Organization settings > API and turns it on there. The publisher has no parent organization, so this is the whole path. Had it been linked to a parent, the parent's Primary Owner would enable it, or, under Centralized Management, a parent Owner would do so at admin.claude.com > API keys.